`--use-anthropic-git-proxy` is a runner flag in Claude Code self-hosted environments that routes `github.com` git traffic through `api.anthropic.com`, so the runner doesn't need a direct path to `github.com`. Two cases bring that path back: setting `--push-outcome-on-release`, and pushing from a `post-session` hook. Otherwise, a deployment without a self-hosted Agent Proxy needs egress on port 443 or 22 to each git host its sessions clone from and push to, such as `github.com` or a GitHub Enterprise host. Self-hosted environments run cloud sessions on your own runners and are in public beta on Team and Enterprise plans.